**IP allowlist** is a toggle whose new position has no effect until you click **Save** and confirm. It belongs to the beta IP allowlisting feature for Claude Platform and Claude Enterprise organizations. After the save, changes can take up to 15 minutes to apply. Claude Enterprise has three cases where the wait can be longer: connections that are already open, the Office add-ins, and Remote Tools.